**Decision Guide: In Person or by Livestream at Code with Claude**

Anthropic offered two ways to take part in Code with Claude, its series of developer events in San Francisco, London and Tokyo. One was an in-person seat, and the other was the livestream. Three questions sort out which route applied to a given person.

**Was an application submitted before the window closed?** Seats in the room were given out by application, since space was limited. Once applications had closed, Anthropic said that accepted attendees would hear by email in early April. Someone who had applied was therefore waiting on that notice, while someone who had not applied could no longer do so.

**Was travel to one of the cities impractical?** Anthropic announced that the San Francisco event on May 6, the London event on May 19 and the Tokyo event on June 10 would all be livestreamed, so people could watch live from anywhere. Access required registering, and Anthropic said that it would send registrants details closer to the event.

**Did price affect the choice?** It did not, because neither option carries a fee. Attending Code with Claude in person is free, and so is livestream access.

Take an engineer who learned of the London event after applications had closed. An in-person application was no longer possible, but that engineer could register for the livestream, receive the details from Anthropic nearer to May 19, and watch at no charge.